**Q: We have a connector in Claude and a separate web app. I assumed each needs its own OAuth registration for Claude login. Is that how it goes?**

One registration covers both. For Sign in with Claude (currently in beta), you register your product as a single OAuth app and get its client ID. Your connector and your product then both use that same app.

So a person adding your connector inside Claude and a person choosing Claude on your website's login page are signing in through the one OAuth app you set up. You don't create a second app for the second entry point.